**Checklist for a valid project tag value**

The character rules for a project tag value, enforced on values sent to the Claude Admin API's beta project tag endpoints, are these:

- Length is 1–256 characters, and spaces and commas are allowed inside.
- The first and last characters aren't whitespace.
- The value doesn't start with `anthropic:`, whatever the letter case.
- It holds no tabs, line breaks or other control characters.
- It holds no invisible characters, such as zero-width spaces or the joiners inside combined emoji.